The Claude directory is a single catalog shared by four places: claude.ai, the Claude desktop app, the Claude mobile apps, and Cowork. A developer submits a plugin bundle or an MCP connector through the developer portal at claude.ai/directory/manage, and once that submission's status reads **Published**, its listing shows up in this one common directory. The desktop app does not have its own catalog separate from claude.ai, and neither do the mobile apps or Cowork.